**Keeping a large team's designs within company guidelines**

When a larger team needs its design work to match company guidelines, Anthropic's approach in Claude Design is to let someone settle on a single standard. Although the product can import several design systems, one of them can be approved as the standard system, and edits can be locked down. Both actions belong to the admin role that Anthropic added to Claude Design.